The Anthropic Terraform project's Individual Contributor License Agreement v2.2 includes a warranty disclaimer in section 6. Unless applicable law requires otherwise or it is agreed to in writing, contributors provide their Contributions on an "AS IS" basis, without warranties or conditions of any kind, either express or implied. The disclaimer covers, without limitation, warranties or conditions of title, non-infringement, merchantability, or fitness for a particular purpose.